A lab technician receives an email from a collaborator containing only a code that starts with "syn" and a request to look into that item. She does not know how to describe it in words, and she wants Claude to address exactly that one.

With the Synapse.org connector in Claude, she can put the syn identifier straight into her prompt. This works for different kinds of Synapse items:

- A file: "What's the processing history for file syn51543273?"
- A dataset: "Show me the custom metadata fields for dataset syn66364675"
- A project: "Give me a quick overview of the data assets in the SEA-AD challenge project with agentic track (syn66496696)?"

Knowing the identifier does not change access, which each project's controls govern.